**Q: I asked an AI "Pick a random number between 1 and 10" in several new chats and kept getting 7. Isn't it supposed to be random?**

A: Not when you phrase it that way. Claude Academy's AI Fluency for Scientists (beta) uses this prompt to show that an AI returns answers based on statistical probabilities. The AI learned from what people wrote, people have favorite numbers, and 7 is the most common, so the AI often gives 7 as the most likely answer. Kubovy and Psotka (1976) asked 558 people for the first digit that came to mind, and about 28% chose 7. A random number generator would pick each number about 10% of the time. The course names no model version, and its chart of AI picks is illustrative, not measured.